A business development lead at a software company receives several confidentiality agreements a week from prospective partners and wants to know which ones really need the legal team before forwarding them all.

The nda-review skill in the Commercial Counsel plugin (`commercial-legal`) of Anthropic's claude-for-legal GitHub repository is built for this person. It is a reference skill for fast triage of inbound non-disclosure agreements (NDAs), sorting each into GREEN, YELLOW or RED. The purpose is that a team spends lawyer time only on the NDAs that need it, and the skill is designed for sales and business development staff to self-serve before contacting legal. It is loaded by `/commercial-legal:review` when an NDA is detected. The plugin's README describes every output as a draft for attorney review, not a legal conclusion.